**Matching runs down the hostname tree, never up or sideways**

Coverage flows from a listed host to the names below it. Parents and siblings stay outside, which explains why an agent allowed `docs.example.com` cannot fetch `api.example.com` or `example.com`. The same logic applies to `www.example.com`, a subdomain that is a separate entry from `example.com` and does not include it. A developer who wants both lists only the bare domain. Uppercase and lowercase spellings of a hostname compare as equal. Claude Managed Agents, under the `managed-agents-2026-04-01` beta header, matches this way for `allowed_domains` and `blocked_domains` on its `web_search` and `web_fetch` tools.